**What is the Lusha plugin I see in the Claude marketplace?**

Lusha is a plugin for sales prospecting, listed at claude.com/marketplace/plugins/lusha. Its purpose, as the listing puts it, is to let you prospect, enrich and build call-ready lead lists from Lusha's B2B (business-to-business) intelligence platform. The listing highlights three things the plugin draws on for that work: verified phone numbers, company signals and lookalike targeting. Lookalike targeting here means finding companies or contacts that resemble a set of references you supply, such as your best customers. The listing page carries an "Add to Claude" link.